`slack_channel_set_up_settings_conflict` is the HTTP 409 error code of Set Up Slack Channel (`POST /v1/organizations/claude_tag/slack_channels`), a beta endpoint of the Claude Tag API. It appears at `error.details.error_code` when the request set the channel up and something else then changed the channel or removed it. None of the values the request sent in `settings` were stored.